The `k12-lesson-differentiation` skill in Anthropic's k12-teacher-skills repository bars instructional-design terminology from student pages on all tier documents. Its reasoning is that these are teacher words, and on a worksheet they read as labels about the student, not for the student. "CER" is written out as Claim / Evidence / Reasoning. The terms "sensemaking check", "formative check", "misconception", "scaffold", "tier", "differentiation" and "anchor task" give way to student words such as "Check your thinking", "Try this together" and "If you finish early".